Calling Claude Platform's Admin API, the interface for managing an organization in code, doesn't always require a dedicated Console Admin API key. A key can act with the permissions of the account it is linked to, provided its scope is the organization, and either the `authorization: Bearer` header or the `x-api-key` header can carry it. Two key types work this way: the personal key and the service account key. Endpoints and actions reserved for an `org:admin` access token remain an exception.